More relevant and insightful assistance from Claude was the goal Anthropic gave, on September 10, 2024, for connecting Claude to the data sources that matter most to its customers. Anthropic said it was building native integrations to make those connections. The first of them, by Anthropic's description, was the GitHub integration that arrived with the Claude Enterprise plan.